`:memory_store` is the `type` of the one entry to skip when reading IDs from a Claude Managed Agents resource listing in Ruby, because a memory store entry has no `id`. The listing comes from `client.beta.sessions.resources.list(session.id)`, which places the session's resources in `.data`. The type is compared as a Symbol, with a leading colon, not as a string.

```ruby
listed = client.beta.sessions.resources.list(session.id)
listed.data.each { |entry| puts "#{entry.id} #{entry.type}" unless entry.type == :memory_store }
```